`share-content-dimension-change` fires in the Zoom Video SDK for Web when the dimensions of a screen share change. According to the events reference in the partner-built Zoom plugin for Claude, the payload has three fields: `width` and `height`, both numbers, and `type`, which is either `'received'` or `'sended'`. The sending value is spelled `'sended'`, so code that compares `type` has to use that exact string.

```typescript
client.on('share-content-dimension-change', (payload: {
  width: number;
  height: number;
  type: 'received' | 'sended';
}) => {});
```